Homeowners using a renovation planner sometimes get a guide that ends mid-sentence, yet the error log is empty. The developer had expected the `catch` block to fire whenever output ran out of room.

Nothing went wrong from the runner's point of view. In the TypeScript SDK's beta streaming tool runner, a turn that reaches `max_tokens` while writing only text, with no `tool_use` block, raises no error. The loop simply ends, and the runner hands back the truncated text as its final message. To warn the homeowner, the app reads the stop reason itself:

```typescript
// inside: for await (const messageStream of runner)
const message = await messageStream.finalMessage();
const hasToolUse = message.content.some((b) => b.type === "tool_use");
if (!hasToolUse && message.stop_reason === "max_tokens") {
  console.log("\n[This guide was cut short]");
}
```

A `max_tokens` turn that does contain a tool call is different: the code should stop there before the tool executes.